Priya maintains an internal ticketing tool that her company wants reachable from Claude in Excel and Word. It works from Claude Code, but she wants to know whether a browser will accept it before rollout. The Claude for M365 Office add-ins send every connector request from `https://pivot.claude.ai`, so her MCP server must answer the browser's CORS preflight, an `OPTIONS` request that asks which headers are allowed. She can send one from her terminal:

```bash
curl -si -X OPTIONS https://mcp.example.com/mcp -H "Origin: https://pivot.claude.ai" -H "Access-Control-Request-Method: POST" -H "Access-Control-Request-Headers: content-type,mcp-protocol-version"
```

That command names the two headers the add-in sends to every server. Priya appends any others that apply to `Access-Control-Request-Headers`: `mcp-session-id` if her server returns session IDs, `authorization` after an OAuth sign-in or when set in `headers`, and each name in her entry's `headers`. The test covers the preflight only.